**I'm updating our cost spreadsheet. I assume Claude Opus 5.5 costs more than Claude Opus 5, being newer?**

It launched at a lower price. Anthropic released Claude Opus 5.5 on September 22, 2026, at $4 / $20 USD per MTok (million tokens), while Claude Opus 5 was listed at $5 / $25 USD. The model ID for your requests is `claude-opus-5-5`. A few other specifications belong on the same row: a 1M token context window, 128k max output tokens, and adaptive thinking that is always on. Anthropic described Claude Opus 5.5 as a model for long-running agentic coding and knowledge work.